**How do I look up a single Managed Agents session on Bedrock if I already have its ID?**

Call the Get Session (Amazon Bedrock) endpoint, which is part of the beta Claude API. It is a plain `GET` request:

```
GET /anthropic/v1/sessions/{session_id}
```

The one path parameter is `session_id`, a string that uniquely identifies the session you want back. Substitute your ID into the URL, so a session such as `sesn_011CZkZAtmR3yMPDzynEDxu7` is fetched at `/anthropic/v1/sessions/sesn_011CZkZAtmR3yMPDzynEDxu7`. Each call returns one Managed Agents session on Amazon Bedrock, the one whose identifier you supplied. Note that the Bedrock path begins with `/anthropic/v1/`, so keep that prefix when you build the URL.